**Q: Someone quoted me "84% cheaper" for Claude Haiku 5.5. Cheaper than what, and how solid is that number?**

The comparison is with Claude Haiku 4.5, and the unit is cost per passed attempt on Anthropic's Claude Managed Agents task set. Haiku 4.5 ran as served, and Haiku 5.5 ran at `medium` effort. Two changes combine to give about 84%: token cost per attempt dropped from $0.041 USD to about $0.010 USD, and the share of attempts that passed climbed from 62% to 93%. As for solidity, the result rests on one run per model, so confirm it on your own tasks before planning around it.